Keep the user profile ID in place and get in touch with the Anthropic account team: that is the instruction for one error a platform can hit while registering a customer's bucket for Enterprise Frontier Safeguards (EFS). Stripping the ID from the call and submitting the registration again is not allowed as a way around the problem. The error that calls for this handling is `grant_required`.